**Keeping a profile directory away from every srt session on Windows**

A program that embeds Anthropic Sandbox Runtime may want its own configuration directory unreadable in all sandbox sessions, not just one. srt's alpha Windows support offers three ways to state this, each taking a path inside the user's profile, written absolute or relative to it. The install accepts `profileExclude`, the function `grantWindowsProfileRead()` accepts `exclude`, and `srt-win profile grant --exclude <path>` can be given the flag several times. Paths named this way are called persistent exclusions from the profile read grant.